More than 7,500 rules (SonarSource writes "7,500+"), together with secrets scanning, agentic analysis and quality gates, applied across 40+ languages: this is the set of checks that SonarSource says reaches every line of code Claude writes. They are the same quality standards that already govern code written by developers. SonarSource delivers them to Claude's output through the SonarQube plugin in the Claude plugin marketplace.